# Choosing an `onFailure` value for `PreToolUse` hooks in Code Mode

In Claude Code's experimental Code Mode, Claude writes JavaScript that makes tool calls, and a `PreToolUse` hook can check those calls. The hook's `onFailure` setting decides what happens to a call from code when the hook itself goes wrong. The outcomes below hold for `command` and `http` hooks on v2.1.329 or later.

| `onFailure` | Hook times out | Hook fails another way, such as a missing script |
| :- | :- | :- |
| Not set | Refused | Goes on to permission checks, with rare exceptions |
| `"block"` | Refused | Refused |
| `"continue"` | Goes on to permission checks | Goes on to permission checks |

**Should a broken hook always stop the call?** Make the hook a `command` or `http` hook and set `"onFailure": "block"`. A timeout and a missing script then both end in a refusal. Where the same hook appears in several settings files, every copy needs the same `onFailure` value.

**Is a slow hook refusing calls that you want to proceed?** The error you would see is `the hook did not finish`. Setting `"onFailure": "continue"` on a `command` or `http` hook fixes it, but the call then moves to permission checks after any kind of hook failure, not only a timeout. Raising the hook's `timeout` is the other fix. If an agent hook keeps giving that error, put the check in a `command` hook.

**Can you leave it unset?** You can, provided the uneven default suits you. A timeout refuses the call, while a different failure lets it continue to permission checks apart from rare exceptions. A hook whose script is missing therefore usually doesn't stop a call from code.